A cent separated two results on Anthropic's SWE-bench Pro subset (not comparable to the public leaderboard): $0.11 USD and $0.12 USD per solved task, a gap of about 7%. The lower figure came from Claude Sonnet 5.5 at its default `high` effort, solving 87.6%. The higher one solved 87.4%, which is within run-to-run noise, and came from a model that charges twice as much for every kind of token, cache reads included: Claude Opus 5.5 at `low` effort.